# Which Zoom for Claude Tool Fits the Job? A Guide by Name

The Zoom for Claude connector brings Zoom meetings into Claude through a set of named tools. Its Claude marketplace listing provides the names without descriptions, so this guide sorts four groups of tools by what their names indicate.

**If the job concerns a meeting itself,** look at the meeting management tools. `meeting_create`, `meeting_update`, and `meeting_delete` are named for making, changing, and removing a meeting. The fourth, `in_meeting_control`, is the one that does not start with `meeting_`.

**If the job is to make a file,** there are two candidates: `create_new_file_with_markdown` and `hub_create_file_from_content`.

**If the job is to read a file or a note,** three tools are named for getting content. `get_file_content` and `hub_get_file_content` refer to files, and `my_notes_get_note_content` refers to a note. Together with the two creation tools, these make up the connector's five file and note tools.

**If the job is about who collaborates on a file,** the four canvas collaborator tools apply:

- Adding: `canvas_add_file_collaborators`
- Listing: `canvas_list_file_collaborators`
- Changing a role: `canvas_modify_file_collaborator_role`
- Removing: `canvas_remove_file_collaborator`

**If the job involves the connector's capabilities,** Zoom for Claude has four tools with the `capabilities_` prefix. `capabilities_discover` and `capabilities_describe` are named for discovering and describing capabilities. `capabilities_invoke_read` and `capabilities_invoke_write` are named for invoking them, one for reads and the other for writes.